**Q: I have to type the slash command to use the campaign planner in Anthropic's Marketing plugin, right?**

A: No, the slash command is only one of two triggers. The campaign-plan skill in Anthropic's Marketing plugin, which writes a marketing campaign brief, is triggered when the user runs `/campaign-plan`, and also when the user asks to plan, design, or build a marketing campaign. A plain request in ordinary words therefore counts.

For people who do use the command, the skill's front matter gives this argument hint:

```yaml
argument-hint: "<campaign objective or product>"
```

The text that follows `/campaign-plan` is meant to be the campaign's objective or the product being promoted.